**Safeguards in computer use for Claude Cowork and Claude Code**

Computer use, which lets Claude control a user's screen in Claude Cowork and Claude Code, was built with safeguards that minimize risk, according to Anthropic. Prompt injection is one of the risks the company names. While Claude is using the computer, Anthropic's system automatically scans activations within the model to detect such activity.